**Is it an outdated verifier or a security finding?**

A scheduled check of the Access Transparency transparency log (beta) suddenly rejects each new event because its inclusion proof misses the signed root hash. One harmless cause exists: the log now writes entries in a leaf version that your verifier release cannot rebuild. To test for it, preserve a copy of the state file and the output, install the newest release, and point it at the original `--state` file. A release that rebuilds the version clears the errors. If you were already current, or upgrading changes nothing, handle it as a security finding. `axt-verify` signals this condition with exit status `1`.